**Q: We may share samples with other labs and possibly publish family trees from our trial. Does the protocol template in the clinical-trial-protocol skill prompt for any of that?**

A: It prompts for both in Section 10.1.3, Confidentiality and Privacy, of FDA-Clinical-Protocol-Template.md (anthropics/healthcare). Among the items to consider including are a discussion of the circumstances in which data or samples will be shared with other researchers, and a discussion of plans to publish participants' family pedigrees, with a description of measures to minimize the chance of identifying specific families. The same list suggests describing any situations in which personally identifiable information will be released to third parties, and discussing additional features that protect confidentiality, such as the use of a certificate of confidentiality.